**Q: I'm brand new to this and would love some working code to read before I start. Where are the docs and a sample for the Zoom Video SDK on Linux?**

Three links appear at the top of the `video-sdk/linux` skill, which is part of the Zoom plugin in Anthropic's knowledge-work-plugins repository. For code to read, the sample repository is https://github.com/zoom/videosdk-linux-raw-recording-sample. The official documentation for the Zoom Video SDK for Linux is at https://developers.zoom.us/docs/video-sdk/linux/. The API reference sits on a different host, at https://marketplacefront.zoom.us/sdk/custom/linux/.